Enterprise Frontier Safeguards (EFS) comes with eligibility rules for platforms that serve Claude to their own end customers, because not every such customer can get EFS through the platform. The rules take effect when the platform onboards a customer, and they settle two matters. One is how the platform establishes whether that customer is eligible. The other is how the platform serves a customer who ends up without EFS.